**Q: I figure Research Only mode in the clinical-trial-protocol-skill has Claude load all the reference files up front and then work through them. Correct?**

No, the skill asks for the opposite. The clinical-trial-protocol-skill in anthropics/life-sciences splits its work into subskills, which are markdown instruction files in `references/`, and it tells Claude to read each one only when its step is ready to execute, not before. The stated reason is that pre-reading all subskills wastes context and memory. The Research Only workflow runs just two steps:

- Step 0: `references/00-initialize-intervention.md`, which collects intervention information.
- Step 1: `references/01-research-protocols.md`, which covers clinical research and FDA guidance.

Any step already marked complete in the metadata is skipped with "✓ Step [X] already complete".